The help desk lead at a hotel group is writing support scripts and needs to know what staff will see when they link their Microsoft account in Claude Desktop. Some get a system account picker and others get a browser tab, and she would like to choose the behavior.

In Claude Desktop on 3P, the `microsoftAuthBroker` configuration key controls whether sign-in for the local Microsoft 365 connector uses the OS identity broker, which shows the account picker, or the browser. It has three values:

- `auto` (default) uses the broker where it is available and the browser otherwise, which explains the mix.
- `disabled` always uses the browser. Device-based Conditional Access policies block that sign-in unless the browser provides the device identity.
- `required` makes sign-in fail when the broker is unavailable instead of opening the browser. It needs Claude Desktop 1.49585.0 or later on every device and is not supported on Linux.